**The time limit for a held wait call**

The time limit on a wait call, Claude's request to wait for an async tool result in the Claude API, is the smaller of `timeout_seconds` and `max_wait_seconds`. You set the latter in `tools`, and Claude sets the former in its call:

```json
{ "type": "wait_20261101", "name": "wait", "max_wait_seconds": 600 }
```

```json
{ "type": "tool_use", "id": "toolu_02", "name": "wait", "input": { "timeout_seconds": 120 } }
```

Here the limit is 120 seconds. With neither set there's no limit, so consider your own. It covers one wait only, and Claude can call `wait` again. To give up on a call that never finishes, end the call. Async tools need a supporting model.